A bookkeeping app's listener quits whenever the session reports that it is idle. Jobs that need an approval get abandoned, because the code has already stopped listening.

In Claude Managed Agents, idle does not always mean done. A `session.status_idle` event whose `event.stop_reason.type` is `"requires_action"` means the session is waiting on the client, so streaming must continue. The loop should exit on any other idle stop reason, and on `session.status_terminated`. A plain `break` would leave only the `switch`, so TypeScript code labels the loop:

```typescript
const stream = await client.beta.sessions.events.stream(session.id);
// send the user.message here

loop: for await (const event of stream) {
  switch (event.type) {
    case "session.status_idle":
      if (event.stop_reason.type !== "requires_action") break loop;
      break;
    case "session.status_terminated":
      break loop;
  }
}
```

The `break loop` statement exits the `for await` from inside the `switch`.